After Lena added examples, step-by-step reasoning and schema lookup to her dashboard's SQL generator, answers came slower and the bill rose. The recorded Promptfoo run in the Claude Cookbook guide "Text to SQL with Claude" (September 23, 2024) showed the same pattern on two older models, Claude 3 Haiku and Claude 3.5 Sonnet: each added prompting technique raised latency, tokens and cost.

For Claude 3.5 Sonnet, moving from the basic prompt to RAG (retrieved schema) plus few-shot examples plus chain-of-thought reasoning raised average latency from 1887 to 4614, average tokens from 309 to 984, and cost from 0.020 to 0.050. Its pass rate went from 88.9% to 100% over the same change.

Those figures are hardcoded from that run. To decide which techniques are worth keeping, Lena re-runs the evaluation on current models with `promptfoo eval` and weighs pass rate against the overhead.